**Two catalogs allowed, and no side door**

A game studio's IT lead, Tomasz, has limited Claude Code to two plugin catalogs, yet an engineer still loads an experimental plugin straight from a folder on her laptop by starting Claude Code with `--plugin-dir`. His first step was the common lockdown: the managed `strictKnownMarketplaces` allowlist admits the official marketplace and the studio's own marketplace, a marketplace being a catalog of plugins fetched from a git repository, URL, or local path.

That allowlist governs marketplace sources and doesn't block `--plugin-dir`. The missing half is `disableSideloadFlags`, another managed setting, which rejects `--plugin-dir` and `--plugin-url` among other options. With it set in managed settings alongside the allowlist, users can't load plugins from a local directory or a URL either.